Querying business data through shared metric definitions, and building dashboards, reports and automations from live data, is the job of a plugin in the Claude marketplace called Motley AI. Its listing refers to those shared definitions as a semantic layer and sums up the plugin this way: "Query your business data through a semantic layer of shared metric definitions, and build dashboards, reports, and automations from live data."